**Questions and answers: spend columns and user counts in Claude for Government tenant analytics**

These answers apply to the **Analytics** page in the Claude for Government tenant admin portal, which is in beta, and to its CSV exports.

**Why is the spend amount blank on a line with many requests?**
Estimated spend covers self-managed tiers only, while requests cover Anthropic-managed tiers too. Look at the line's `spend_covers` value. If it is `none_all_anthropic_managed`, all of the requests ran on Anthropic-managed tiers, and `estimated_spend_usd_before_discounts` is left empty.

**What else can `spend_covers` say?**
With `all_requests`, the estimate covers every request on the line. With `self_managed_only`, it covers the requests on self-managed tiers and omits those counted in `anthropic_managed_tier_requests`. With `no_usage`, the line has no requests at all.

**Why does my file have no `spend_covers` column?**
It is a **This table** export, the one file type without that column. There the estimate is named `estimated_spend_usd`. It is the same estimate that other files call `estimated_spend_usd_before_discounts`, but usage on Anthropic-managed tiers appears as 0. A 0 in that file therefore doesn't prove that nobody used Claude.

**Can I report the estimate as what we owe?**
No. It precedes any discount in your agreement, and it isn't your invoice.

**Why do Active users and Members with usage differ?**
They have different thresholds. To be an active user, a person must have been answered by Claude at least once in the range. Any usage in the range makes a person a member with usage, and merely opening Claude Desktop is enough.